A team that wants a channel or an alert left alone says so, and the exception is recorded in the oncall memory, the workspace's shared oncall notes. Without such an exception, posts judged to be alerts or incidents get picked up unasked. Repeats and twins receive a one-line pointer to the live thread, flapping alerts are noted but not chased, and anything humans are already handling is left to them. The remainder get a first-pass investigation. Claude follows this sequence under claude-tag-oncall, the oncall plugin for @Claude Tag in Slack.